**How does a Mantle upstream in the Claude apps gateway authenticate, and which AWS identity needs the permissions?**

The `auth` block on a `mantle` upstream, which sends inference to Amazon Bedrock's Mantle endpoint, is optional and accepts the same keys as the `auth` block on an Amazon Bedrock upstream. An empty `auth: {}` uses the AWS default credential chain.

Where you grant Mantle's IAM actions depends on whether the upstream has an `assume_role` block, which names a role that its requests go through. If it has one, grant the actions to that role. Otherwise, grant them to the upstream's AWS identity.

The `mantle` provider needs Claude Code v2.1.283 or later on every gateway replica, and `assume_role` on it needs v2.1.318 or later.